**Moving a Claude workload to Vertex. I remember what the defaults were from the last project, so can I reuse those in my cost estimate?**

Check them again first. Three kinds of facts on Claude Platform change across releases:

- Per-model defaults: what happens when a request omits `thinking` or `effort`.
- Parameter support: whether a given model accepts `effort`, and which levels it supports.
- Platform availability: whether a feature is offered on Amazon Bedrock, Vertex AI or Microsoft Foundry.

What you remember from an earlier project may describe an older release. For the exact model and platform you plan to use, look up each answer in Anthropic's current documentation or query the live Models API. Never assume one of these values, and avoid copying it into a long-lived internal guide, where it can go stale.